**Claude called a tool without its required `package` argument, and my handler raised. Where should errors like that go in an async-tools loop?**

Back to Claude, as a `tool_result` with `"status": "failed"`. Async tools on the Messages API let slow calls finish in the background, so by the time you dispatch a response's calls you may already hold late results from earlier ones. Leaving the loop then loses those results and Claude's response. Anthropic's Python example handles three cases this way: a missing input ("Missing input: package"), an unrecognized name ("Unknown tool: ..."), and an exception from the tool.

```python
try:
    first_results.append(first_result(call.name, call.id, call.input))  # your dispatcher
except Exception as error:
    first_results.append({"type": "tool_result", "tool_use_id": call.id,
                          "content": f"{type(error).__name__}: {error}", "status": "failed"})
```

Use `status` alone here, since a block can't also carry `is_error`.